**Paying for an advisor tool with an existing commitment**

A procurement lead at a financial services company receives a request from the advisory division, which wants an AI assistant for its financial advisors called Zocks. The company already has a commitment with Anthropic, and she wonders where to buy the product and whether that commitment can count toward it.

It can. Zocks is available to buy through the Claude Marketplace, where it is listed as an "AI Platform for Financial Services" powered by Claude. An organization that has an existing Anthropic commitment can apply that commitment to Zocks. The condition is that the commitment already exists, as it does in her company's case.

For the next step, the Zocks listing invites buyers to "Contact our team to find the right path for your organization." The listing is at claude.com/marketplace/agents-products/zocks.